After stopping a key in the Claude Console, you can confirm the result through the Admin API. Deletion is permanent, yet List API Keys keeps returning the deleted key, so its presence in the list doesn't mean that it works; look for `status: "archived"`. A key that was only disabled is reported as `"inactive"`, and re-enabling it brings back `"active"`. All three values are found in the key's `status` field.